**Designing our Claude Tag Bundle config: `acme-labs/*` or every repo spelled out? Can I switch later?**

An `owner/*` entry such as `acme-labs/*` covers every repository that Claude's GitHub App reaches in that GitHub organization, including those it reaches later. Named entries don't extend to repositories reached later.

Switching from the wildcard to names has two consequences in the Claude Tag API (beta, Claude Enterprise organizations only). First, the list stops covering repositories that the GitHub App reaches afterward. Second, replacing the wildcard with named repositories counts as adding them, and organizations with restricted changes can't do that. The same swap is required if you later want to remove one repository that the wildcard covers, or make it read-only, so consider that when choosing.